An API key that lives outside the Default workspace changes how a Claude Managed Agents trace link is written. The address has two variable parts, the workspace and the session ID. Use the word `default` for the first part when the key is in the Default workspace, and the workspace ID otherwise. The Default workspace version is `https://platform.claude.com/workspaces/default/agents/sessions/{session.id}`, and a small Python helper can cover both cases:

```python
def trace_url(session, workspace="default"):
    # pass the workspace ID if the API key is not in the Default workspace
    return f"https://platform.claude.com/workspaces/{workspace}/agents/sessions/{session.id}"
```